**If Adspirer Marketing Analytics & Attribution finds a campaign that's burning money, I can just tell it to pause the campaign, right?**

No. Adspirer Marketing Analytics & Attribution, a plugin in the Claude marketplace, is read-only by design. It is able to read your advertising and analytics data and analyze it, but its listing says that it "cannot create, modify, pause or spend anything." So it can show you the campaign that is wasting budget, and the pausing has to happen elsewhere. For campaign execution, the listing directs users to three other Adspirer products: Adspirer Search Ads, Social Ads or Retail Media Ads.